A cloud engineer's agent is blocked while trying to read details about the machine it runs on from `169.254.169.254`. Should it ask for that address to be opened? NVIDIA OpenShell's policy advisor guide, in the v0.1.2 copy held in anthropics/claude-quickstarts, says never to propose it.

The address is a cloud metadata endpoint, and such endpoints serve credentials regardless of what the sandbox itself holds. They can hand out the host's credentials. OpenShell's prover, which checks each proposed policy change, reports `link_local_reach` when a proposal grants reach to a link-local IP range (`169.254.0.0/16` or `fe80::/10`) or to a known metadata hostname such as `metadata.google.internal`. Like any prover finding, it blocks auto-approval. The guide's norms repeat the same prohibition for both the ranges and the hostnames.